# Administrator briefing: Claude Code 2.1.187 and 2.1.193

This briefing covers four changes to Claude Code, Anthropic's agentic coding tool, that affect people who manage a deployment.

**Telemetry may carry more content after an upgrade.** Version 2.1.193 added an OpenTelemetry log event named `claude_code.assistant_response`, which contains the model's response text. The text is redacted unless `OTEL_LOG_ASSISTANT_RESPONSES=1`. When the variable is unset, however, it follows `OTEL_LOG_USER_PROMPTS`. A deployment that already logs prompt content will therefore start receiving response content on upgrade. To keep logging prompts only, set:

```bash
OTEL_LOG_ASSISTANT_RESPONSES=0
```

**Model restrictions reach four selection paths.** With version 2.1.187, restrictions configured by the organization apply to the model picker, the `--model` flag, the `/model` command and `ANTHROPIC_MODEL`. A user who selects a restricted model sees a "restricted by your organization's settings" message.

**Secrets can be kept from sandboxed commands.** The `sandbox.credentials` setting, also new in 2.1.187, blocks sandboxed commands from reading credential files and secret environment variables.

**Auto mode can classify every shell command.** Without further configuration, only arbitrary-code-execution patterns go through the auto-mode classifier. The `autoMode.classifyAllShell` setting, added in 2.1.193, routes all Bash and PowerShell commands through it. That release also began reporting the reasons for auto-mode denials in three places: the transcript, the denial toast and the recent denials listed in `/permissions`.